**Guardrails in the Commercial Counsel plugin**

The Commercial Counsel plugin in Anthropic's claude-for-legal repository describes three guardrails in its README. First, citations are tagged by source, so users know which ones came from a research tool and which need checking. Second, privilege markers are applied conservatively "so nothing waives by accident." Third, consequential actions such as filing, sending and executing are gated behind explicit confirmation.